A connection to `api.getwhys.io` is what the connector called Getwhys provides in Claude. That connector is one of two items bundled together in a single Claude marketplace plugin, and the second item is a skill, `validate-gtm-output`, for go-to-market (GTM) work. The plugin that packages this connector and this skill is GetWhys, listed on claude.com as a way to ground marketing, sales, and go-to-market work in what real buyers said.